A partnerships manager named Tomás is about to travel for two weeks and wants his meeting prep to cover the whole trip. Last time he asked for a briefing, it only covered the coming week.

That happened because the weekly-brief command in the Common Room plugin, a partner-built plugin in Anthropic's knowledge-work-plugins repository, falls back to the next 7 days when no range is given. Its argument hint states this:

```
argument-hint: [date range, defaults to next 7 days]
```

The date range is optional. Whatever Tomás supplies as the argument reaches the command through `"$ARGUMENTS"`, and Claude is told to retrieve external meetings for "the next 7 days (or the date range specified in "$ARGUMENTS")". To cover his trip, Tomás gives the two-week range as the argument when he runs the command.